**Has Anthropic audited this MCP server?**

No MCP server is security-audited or managed by Anthropic, whether or not it appears in a listing. What Anthropic does perform is a check of connectors against its listing criteria, and that check happens before a connector is added to the Anthropic Directory (https://claude.ai/directory). This matters in Claude Code, where users can by default connect any MCP server and administrators can restrict which ones run.